**We outsourced authentication to an identity vendor years ago. Does that rule us out for sign-up with Claude from our connector?**

Vendor hosting is acceptable, provided that you keep control. For this beta feature, which lets new users sign up for your application while they add your connector in Claude, you must control both your authorization endpoint and your login page, whoever hosts them. The endpoint is where Claude's request arrives, and the login page is where your Claude sign-in button goes.

You also need a permission screen. This is the page on your side where a person allows an OAuth client, such as Claude, to access their account with you. It differs from Claude's approval page, where the person approves your request to learn who they are. Check that your vendor arrangement gives you all three pieces.